# Reference Table: The Jurisdiction Delta Check

The vendor-agreement-review skill in the commercial-legal plugin (Anthropic's claude-for-legal GitHub repository) compares inbound vendor contracts with a team's playbook, meaning its recorded negotiating positions. A playbook applies one governing-law preference globally, while enforceability varies materially from place to place. The skill therefore includes a jurisdiction delta check, which tells Claude to test the contract's actual governing law against the top divergences before accepting playbook positions at face value.

The table shows what the skill says about each clause type. The skill tags every one of these items `[jurisdiction — verify]`.

| Clause | What the skill says |
|---|---|
| Non-solicits/non-competes | Unenforceable in California (Bus. & Prof. Code §16600), restricted in many EU jurisdictions, and enforceable with limitations elsewhere. |
| Auto-renewal | "CA GBL §17600-17606", NY GBL §527-a and IL 815 ILCS 601 have specific consumer/B2B notice requirements. Other states vary. |
| Liability exclusions | EU and UK unfair contract terms rules (UCTA 1977, Consumer Rights Act 2015) constrain consumer exclusions. Some US states limit exclusion of gross negligence or willful misconduct. |
| Indemnification | Some states void indemnification for the indemnitee's own negligence. |
| Confidentiality term | Some jurisdictions limit "perpetual" confidentiality to a reasonable period. |

Only the first three rows cite particular statutes; the last two refer to unnamed states or jurisdictions.

When a playbook position conflicts with enforceability under the contract's governing law, the skill supplies this wording for the flag:

```
Your playbook prefers [X], but this contract is governed by [Y] law where [X] is [unenforceable / restricted / subject to statutory override]. `[jurisdiction — verify]`
```